`BetaToolRunner`, the beta helper that automates tool use loops in the Claude API Go SDK, does not support async tools. A Go program that uses async tools therefore needs a manual loop, one written in its own code. The standard manual tool loop is not the template for it, since async tools have a loop pattern of their own.